The system card that applies to Claude Mythos 5 documents the model's safety evaluations, and it treats Claude Fable 5 in the same document. Claude Mythos 5 is the same model as Claude Fable 5, with matching specifications and pricing, and it is offered for defensive cybersecurity work to organizations verified through Anthropic's verification programs. Both model names appear in the card's address: https://www.anthropic.com/claude-fable-5-mythos-5-system-card.